**Telling a paused Managed Agents session from a finished one**

A Claude Managed Agents session that has gone idle may be waiting for your custom tool's output, or it may have stopped for another reason. The waiting case is marked by a `session.status_idle` event whose `stop_reason.type` equals `requires_action`. Match the IDs in `stop_reason.event_ids` against the `agent.custom_tool_use` events you saw earlier to know which calls to run. For other values, `end_turn` and `retries_exhausted` among them, the Python loop in the Claude Cookbook stops reading and exits.